A sales director at a software company records most of her calls in Grain, and the recordings pile up faster than she can rewatch them. She wants Claude to get something usable out of them: an answer to a question, a follow-up, prep for the next call. The Claude marketplace has a plugin for this called Meeting Memory by Grain, at claude.com/marketplace/plugins/meeting-memory-by-grain. According to its listing, the plugin turns Grain meeting recordings into answers, follow-ups, prep, patterns and shareable work product, meaning documents she can pass along to others. The listing page has an "Add to Claude" link, which opens in a new tab. The material the plugin works from is her Grain meeting record.